**Seeing server health and per-tool usage**

A developer who wants to know how much each tool on their remote MCP server is used won't find that breakdown in a plugin's **Usage** tab in Anthropic's directory. Usage by tool, along with the server's health, appears on the connector's dashboard. The organization receives that dashboard by submitting the server as an MCP connector, which also provides a connector listing where it can edit the details and the authentication configuration.